A real-estate listing tool serves agencies through the Claude API and is adding Amazon Bedrock. The developer plans a fresh Anthropic organization for each new platform, plus a spreadsheet that maps every agency to its several IDs.

That spreadsheet is unnecessary. User profiles, whose IDs attribute requests to end customers, should all be created in the organization that already serves the agencies on the Claude API. This rule covers Amazon Bedrock, Claude Models on Google Cloud (Google managed), and Microsoft Foundry, whenever a business also serves end customers on the Claude API.

Two places are wrong for the profiles: a new organization per platform, and any separate organization that the company keeps for its own usage. With everything in the customer-serving organization, each agency has one user profile and one ID across the Claude API and those three platforms.